A UX designer working on a town-hall tool for a housing cooperative is listing what the custom call screen could show live: arrivals, departures, who is speaking, chat, mute icons. She asks the developer which of these the browser can actually be told about.

The Pattern 3 example in the partner-built Zoom plugin's guide "Retrieve Meeting Details and Subscribe to Events" (repository anthropics/knowledge-work-plugins) listens to seven Zoom Meeting SDK events through `ZoomMtg.inMeetingServiceListener()`:

- `onUserJoin` and `onUserLeave` for people entering and leaving
- `onActiveSpeaker` for the current speaker
- `onMeetingStatus` for meeting status changes
- `onReceiveChatMsg` for chat messages
- `onRecordingChange` for recording status
- `onUserUpdate` for audio/video state changes, such as muted or video off

Each is registered the same way:

```javascript
ZoomMtg.inMeetingServiceListener('onUserUpdate', (data) => {
  // Update UI: show muted/video off indicators
});
```

Every item on her list maps to one of these.